**`BetaComplianceReviewCaseStatus` and `BetaComplianceReviewCaseCloseReason`**

`BetaComplianceReviewCaseStatus` is the status of a review case in the Claude platform's beta Compliance API, where a review case is a case that Anthropic sends about flagged messages. The status takes one of two forms, open or closed. A separate object, `BetaComplianceReviewCaseCloseReason`, says why a review case closed.

```
BetaComplianceReviewCaseStatus =
  BetaComplianceReviewCaseOpen or BetaComplianceReviewCaseClosed
```